**Choosing a homepage URL before I publish my Linked billing app. The product runs on `app.example.com` and sign-in callbacks go to `auth.example.com`. Which host should I pick?**

Use `example.com`. A Linked billing app (Claude Platform OAuth, beta) takes its domain from its homepage, and a proven domain covers itself and the subdomains below it. Coverage doesn't extend sideways to siblings: with the homepage on `app.example.com`, a redirect URI on `auth.example.com` isn't covered. With the homepage on the parent, `example.com`, both hosts are subdomains of the app's domain and both are covered. If domains that your organization has already proven cover the homepage and every non-local redirect URI, the redirect URIs don't have to be on the homepage's domain.